The ShipBob connector for Claude uses OAuth, an authorization protocol, to connect to a merchant's ShipBob account. ShipBob's marketplace listing gives the reason in these words: "Uses OAuth, so your data stays secure and scoped to your account." The data in question is the orders, inventory, products and shipments that the connector makes available to Claude live.